Anglers using a fishing-licence app ask about seasons and catch limits, and every request repeats the same long regulations text. The developer hesitates to have that text cached, picturing a saved copy of each conversation.

Prompt caching on `/v1/messages` in the Claude API saves no such copy. Prompts and Claude's outputs are not stored. What Anthropic holds are KV cache representations and cryptographic hashes. They sit in memory for the cache's time to live (TTL) and are promptly deleted after it expires.

Prompt caching is therefore rated a full "Yes" for zero data retention (Legacy ZDR and the beta EFS ZDR) and for HIPAA readiness. Under Legacy ZDR, a Covered Model (one that otherwise requires 30-day retention) is included only if the organization qualifies. Cache diagnostics (`diagnostics`) is rated separately: "Yes (qualified)" for ZDR and not HIPAA eligible.